The key-creation form opens, but none of the compliance permissions can be selected. A developer at a bakery supplier hits this in claude.ai while preparing a tool that reads Claude Enterprise activity.

The credential he is after is a Compliance Access Key for the Compliance API. In claude.ai, the organization's primary owner or an organization owner can create one. When compliance scopes are unavailable, or when the **API** page under **Organization settings** is not visible at all, there are two possible causes: the signed-in role cannot create these keys, or the Compliance API has not been enabled for the organization.

Check the role first. If it is right, ask for enablement. The primary owner enables the Compliance API on the API settings page in claude.ai. If the parent organization is enrolled in Centralized Management, a parent organization owner enables it at admin.claude.com/api-keys instead.